The `anthropic-beta: ce-plugins-2026-09-01` header is optional on List Plugin Versions (`GET /v1/organizations/plugins/{plugin_id}/versions`) in the Claude Plugins API: the endpoint accepts it but does not require it. Omitting it has one consequence, which is that the request must then send the `anthropic-version` header, for example `anthropic-version: 2026-10-21`. The Plugins API is for Claude Enterprise organizations only and is unavailable with HIPAA readiness enabled.